Finding how many claude.ai accounts turned a skill on requires a single-day request that is not cut by `user_id`, `rbac_group_id` or `product` through `filter[]` or `group_by[]`. An organization-wide number would mislead on such rows, so null appears there. A `starting_date`/`ending_date` range also yields null, since members enabling on multiple days would be counted twice, and so does an organization without enable reporting. The field is `enable_count`, counterpart of plugin `install_count`, in Get Skill Usage (`GET /v1/organizations/analytics/skills`), a beta Claude API endpoint for Claude Enterprise that needs `read:analytics`.